**How do I use message threads from C#? I can't find a `Thread` method on my client.**

`Thread` is an extension method in the `Anthropic.Helpers.Beta` namespace, so import that namespace first. It creates the helper for message threads, a beta Messages API feature that keeps a conversation on the server for a short time so later requests carry only new messages. The `Messages` property on `ThreadCreateParams` is required, so pass an empty list if you have no history yet. In outline, with the other parameters elided, these are the two calls:

```csharp
client.Beta.Messages.Thread(new ThreadCreateParams { ..., Messages = [] })
await thread.Send(...)
```

The first call builds the helper, and each turn goes through `await thread.Send(...)`. If the method is still missing, check your version: the helper ships in C# `Anthropic` 13.2.0 and later.